Both Claude Sonnet 5 and Claude Fable 5.1 owe their savings largely to pricing in Anthropic's upgrade measurements on a SWE-bench Pro coding subset. Sonnet 5 used extra tokens per task compared with Claude Sonnet 4.6, yet its lower per-token price on the Claude Platform more than offset them. For Fable 5.1, in the frontier tier, most of the saving was a lower price for cache reads, the prompt tokens served from the prompt cache.